**Q: I came across something called entity-compliance in Anthropic's legal repo. What does it do?**

It is a skill in the corporate-legal plugin, also called the Corporate Counsel plugin, in Anthropic's GitHub repository anthropics/claude-for-legal. The skill works as an entity compliance tracker. From the entity table in your practice profile, Claude builds and maintains a file named `compliance-tracker.yaml`, calculates filing deadlines by entity and by jurisdiction, and surfaces what is due in the next 30/60/90 days. You can use it to initialize the tracker, report upcoming deadlines, update filing status, run a health audit, and export to CSV. Like every output of the plugin, what it produces is a draft for attorney review, not a legal conclusion.